Mechanics at a farm-equipment dealer ask an agent about tractor faults. Short questions work, but when someone attaches the complete service manual for a combine harvester, the conversation ends abruptly.

The dealer's agent runs on self-hosted Claude Managed Agents. On a self-hosted server, a large document can end the session, and so can a large search result. Both need to be small enough to fit the model's context window, which is the amount of content that the model can take in at once.

Instead of the entire manual, send the hydraulics chapter or the pages for the fault code in question. Apply the same care to search results: return a few relevant passages rather than every match in the manual library.